**What is the LinkedIn Posts Skills plugin on the Claude marketplace, and what does it cover?**

LinkedIn Posts Skills - Automations.app is a plugin listed in the Claude marketplace on claude.com. It bundles 12 skills for LinkedIn organic posts. Its listing names the areas those skills cover as editorial planning, thought leadership, tutorials, case studies, launches, carousels, media, polls and analytics. Each skill handles one kind of job. For example, `linkedin-document-carousel-outline` outlines a document post or PDF carousel slide by slide, and `linkedin-neutral-poll-post` designs a poll with its accompanying text. The listing describes the plugin as instruction-only and offers an "Add to Claude" link.